**Limits of `mail.delete`: other connectors and retention policies**

`mail.delete`, when disabled by an administrator, stops the Claude for Outlook add-in from deleting mail, but it has limits. Connectors other than the Microsoft 365 connector keep working tools for deleting mail. Retention policies are also outside the setting: Claude can file a message into a folder that the organization's retention policy later empties, because filing mail remains allowed.